**Got `variant_fields_present` back on a fallback credit retry. Is the token lost, or can I repair the request?**

You can repair it within the 5 minutes after the refusal. Fallback credit is the Claude API beta for retrying a refused request on another model, and `usage.fallback_credit` reports a `reason`. Three reasons come from what the retry contained:

- `variant_fields_present`: the fallback model doesn't accept some settings. Remove the fields listed in `remove_to_redeem`.
- `body_mismatch`: a field, a message or a beta differs from the refused request. Restore it, or leave out the assistant message that you added.
- `continuation_only`: server tools ran, and the retry didn't continue the response. Add the refused `content`.

One caveat applies: a token from a message thread has only 1 use.